During an update to a print shop's job-queue assistant, the freshly started containers log an `at capacity` line. The developer's instinct is to rerun the commands straight away and leave the failed attempt where it is.

He should clean up first. He is applying a change to a Claude Enterprise MCP tunnel on one Docker Compose host with the no-gap method, which starts a second Compose project beside the first. Three of its steps end in a check: the new proxy's log must show `mcp-proxy listening`, the new tunnel client's log must show `relay authenticated` with no `at capacity` line, and the test tool calls must not fail. If any of these checks fails, he removes the new project before trying again:

```bash
docker compose -p "${NEW:?}" down
```

`NEW` is the shell variable holding the new project's name. He also undoes or corrects the edit immediately.